**`mcp-client-2026-09-15` and `mcp-client-2026-11-21` in a late MCP connection**

`mcp-client-2026-09-15` and `mcp-client-2026-11-21` are Claude API beta headers used with the MCP connector. When a server is connected after the conversation has started, the request sends one of them, and it also sends `inline-tools-2026-09-15`, so two beta headers are involved in total. The server's `mcp_toolset` is defined in a `tool_addition` block of a system message. Check platform support before relying on this method.